Three weeks ago Elena, a grant writer, worked out a budget narrative with Claude. Now she scrolls through old conversations to find it and copies pieces into a new chat.

Her foundation uses Claude Desktop on third-party (3P), the mode that routes inference through a provider the organization configures. In Claude Desktop 19.56994.0 or later, Claude on 3P can search the user's earlier chats and tasks on the device, which can replace her manual hunt. If it doesn't work for her, the app version is worth checking against that number.

One consequence matters. The earlier chats are searched on the device, but whatever Claude reads from them becomes part of the current conversation, and that conversation goes to the organization's inference provider. How it is handled there depends on the provider the organization configured.